**I assumed network access and hosting were agent settings in Claude Managed Agents, but I can't find them there. Where do they go?**

They belong to the environment, a separate resource that sessions reference through `environment_id`. A CreateEnvironment request has a required `name`, an optional `description`, a key-value `metadata` object and a `config` object, and `config` holds what you are looking for:

```json
{
  "name": "build-sandbox",
  "description": "Environment for build jobs",
  "config": {
    "type": "cloud",
    "networking": { "type": "unrestricted" },
    "packages": { }
  },
  "metadata": { "team": "platform" }
}
```

`config.type` is either `cloud` or `self_hosted`. `networking.type` is either `unrestricted` or `limited`; `networking` is a union type, so check the SDK types for each variant's exact shape. `packages` is an object. In Python and TypeScript the call is the beta method `client.beta.environments.create`.